Every time the eval for her veterinary clinic's appointment chatbot finishes, a developer pastes the scores into a spreadsheet so she can read them. She built the eval with the claude-api skill's `/claude-api build-eval` workflow, which has its own report builder. The builder reads the flow's directory, `.claude/hillclimb/<flow>/`, and produces `report.html`.

The builders live in `shared/evals/report` under the skill's base directory, the path shown as "Base directory for this skill" when the skill loads. There are two: the full viewer, `build-report.mjs`, and the lite builder, `build-report-lite.mjs`. These commands use the full viewer when its file is present and fall back to the lite builder when it is missing:

```bash
R="<base directory>/shared/evals/report"
B="$R/build-report.mjs"; [ -f "$B" ] || B="$R/build-report-lite.mjs"
node "$B" .claude/hillclimb/<flow>/
```

She substitutes the real base directory and her flow's name, then runs them with `node` available.